Pulpit AI, a tool that turns sermons into content for pastors, did not start on Claude. Anthropic's case study on the company says it originally used a different LLM (large language model), which did not fully meet the unique needs of faith-based content creation. Two shortcomings are given: the earlier model struggled to parse complex theological ideas, and it often produced robotic-sounding content.